**Who said what about Claude Code at Medgate**

Anthropic's case study of the telemedicine provider Medgate quotes people in several roles about the company's Claude Code pilot, which it ran with the consulting firm OWT. Four of them are collected here.

**Stefan Vogel, Medgate's Head of Product Development, on the problem.** His team was dealing with a growing feature backlog and regulatory requirements that kept changing. Vogel said that development cycles "were becoming bottlenecks to healthcare innovation" and that Medgate had to deliver faster while existing systems "remained bulletproof."

**Marc Lecoultre, OWT's CTO, on the choice of tool.** "We evaluated multiple AI coding solutions, but Claude Code's ability to understand complex healthcare domain logic while maintaining code quality standards was exceptional."

**An unnamed senior developer, on the code.** After remarking that "Claude Code understands our healthcare domain complexity," the developer continued: "It generates compliant code, handles medical data validation, and even suggests appropriate error handling for patient-critical scenarios."

**An unnamed business analyst, on specifications.** Analysts in the pilot used Claude to write technical specifications from stakeholder requirements, so that healthcare professionals, compliance teams and developers lost nothing in the handover. "Claude helps us bridge the gap between medical requirements and technical implementation," the analyst said. "It suggests edge cases we might miss and ensures our specs account for all regulatory scenarios."